**Priority tiers in the estate-and-tax-brief skill**

The estate-and-tax-brief skill, part of Anthropic's Claude for Financial Advisors plugin, checks whether a household's accounts are set up the way its estate plan intends. It compares titling (how an account is registered, such as individually, jointly or in a trust) and named beneficiaries against the plan, then reports the mismatches as flags. The skill calls this prioritized list the point of the brief. Flags fall into three tiers, ranked so that the highest-consequence items reach the advisor first.

**High** covers two cases. One is an unfunded trust that holds, or is meant to hold, a meaningful share of the estate. The other is a beneficiary conflict that would actively misdirect an asset, for example an ex-spouse still on file or a minor named with no trust/UTMA wrapper. The skill rates these as the most consequential because they fail silently.

**Medium** covers titling mismatches that do not send an asset to the wrong place outright but still keep the plan from working as intended. Partial trust funding and a wrong account type are the skill's examples.

**Low** covers missing beneficiary designations where a plan default or contingent structure still applies, along with minor documentation gaps.

Tier alone does not settle the order. Within a tier, Claude is told to use judgment on dollar size and consequence. The skill illustrates this with a $50k titling gap and a $5M unfunded trust: both are "High" by category, but the advisor should see the larger one first. When estate-plan data or account data is missing for an account or trust and no comparison can be made, Claude is instructed to say so explicitly instead of dropping the item without comment.